**Recording content in Claude API traces from C#**

To have OpenTelemetry traces of Claude API calls include content, a C# developer configures the Anthropic SDK client when constructing it. The setting is three levels deep in the object initializer: `OpenTelemetry`, then `Traces`, then `ContentMode`.

```csharp
AnthropicClient client = new()
{
    OpenTelemetry = new()
    {
        Traces = new() { ContentMode = OpenTelemetryContentMode.Content },
    },
};
```

Make the calls through that client. The value that asks for content recording is `OpenTelemetryContentMode.Content`.